Redeploying the catering company's menu-costing agent stalls whenever a long job is open: uvicorn receives the stop signal and keeps waiting, and the cleanup code hasn't started yet.

That order matters for a webhook-triggered self-hosted worker in Claude Managed Agents (beta). Anthropic's Python sample defines a `shutdown()` coroutine that cancels in-flight tasks so a work item can upload changed memory files before exit:

```python
async def shutdown() -> None:
    for task in inflight:
        task.cancel()
    await asyncio.gather(*inflight, return_exceptions=True)
```

`inflight` is the set of running tasks. Await `shutdown()` from the host's shutdown hook, such as an ASGI lifespan shutdown. In FastAPI, that is the code after `yield` in the lifespan, and uvicorn runs it on SIGTERM. Because uvicorn lets open requests finish before the hook runs, set `--timeout-graceful-shutdown` to put a bound on the wait.